**Incident states in the On-Call Kit**

Anthropic's On-Call Kit (GitHub repository anthropics/oncall-kit) puts Claude in a team's incident channel and tracks each open incident through four states: active, stale, mitigated and resolved. An incident becomes active when a human declares it, and it becomes mitigated when a human ships a fix. If the symptom comes back, a mitigated incident returns to active. Resolved can be reached from active, stale or mitigated, and in every case a human makes that move, either by closing the incident or by confirming that the mitigation is done.